When a Claude Code feature stays missing through a second and third launch, check how the sessions start. If every run begins in an environment with nothing saved from earlier sessions, each one counts as a first session. If you authenticate to a non-Anthropic host, such as an LLM gateway, using `ANTHROPIC_AUTH_TOKEN` and no API key, Claude Code lacks a credential for the fetch. In setups like these two, later sessions also begin without freshly fetched feature flags, the values from Anthropic that turn flag-gated features on.